**Q: How do I put a skill in a Claude Code plugin, and how does Claude know when to use it?**

A skill is a file named `SKILL.md` that holds instructions. Each skill gets a directory of its own under `skills/`, for example `skills/review/SKILL.md`. Put a `description` in the frontmatter, since that is what tells Claude when the skill applies:

```markdown
---
description: Reviews a pull request for style and test coverage. Use when asked to review code.
---

Review the changed files. Report style problems first, then missing tests.
```

Claude can load the skill when the task at hand matches that description, such as a request to review a pull request. The user can also run it directly as a command: in a plugin named `my-plugin`, this one is `/my-plugin:review`.